**Q: My understanding is that everything the ip-legal cease-desist skill produces is stamped as privileged work product, including the letter we send. Right?**

Not the outgoing letter. In Anthropic's claude-for-legal IP Counsel plugin, the cease-and-desist letter drafted in send mode is an external deliverable that goes to the counterparty, so the skill says it must not carry this header:

```
PRIVILEGED & CONFIDENTIAL — ATTORNEY WORK PRODUCT
```

The header does stay on the documents meant for your own side: the internal draft, the pre-send brief and the triage memo written when you receive a letter. Those keep it per the `## Outputs` settings in the plugin config.